A weekly supplier summary that Cowork produces on a schedule never appears in a restaurant chain's history tool, although the purchasing manager's desktop conversations do. The tool queries one URL.

The Compliance API for Claude Enterprise organizations splits Cowork by where it runs, so the tool needs both session families:

```python
COWORK_SOURCES = {
    "cowork": "/v1/compliance/apps/sessions/local",
    "cowork_remote": "/v1/compliance/apps/sessions/remote",
}
```

The keys of this Python dictionary are values of `product_surface`, the response field that identifies the product. `cowork` means Cowork in Claude Desktop running on the user's machine, a local session. `cowork_remote` means Cowork running in the cloud in Anthropic-managed environments, which includes sessions started on claude.ai web or mobile and cloud runs of Cowork scheduled tasks. The missing summary, a cloud run of a scheduled task, belongs to the second group. Coverage is stable for both.